Redesigned Claude Code projects were introduced by Anthropic with two example uses. In the first, a user sets a goal to reduce an app's checkout p75 latency, then asks Claude to profile each endpoint, test optimizations and open pull requests (PRs) in parallel threads, the sessions that do a project's work. In the second, a user connects API, web and mobile repos and sets a goal to retire a deprecated v1 endpoint. Claude creates a thread per repo to migrate the callers, run the tests and open PRs, and then says which PRs need to merge first.